**Am I right that Anthropic's earnings-analysis skill rejects any earnings release older than three months?**

Yes. The workflow of the earnings-analysis skill, in the earnings-reviewer plugin of Anthropic's anthropics/financial-services repository, applies a three-month rule. Claude is told to write down today's date, look at the date of the earnings release it found, and calculate whether that date is within the last 3 months from today. If it is, Claude proceeds to the next step. If the release is older than 3 months, the workflow treats it as the wrong quarter, and Claude is told to search again for a more recent release rather than proceed with the one it has.